**Adding app tools to an `App` that never declared `tools`**

Consider an MCP App view whose `App` object, from `@modelcontextprotocol/ext-apps`, is created without capabilities:

```ts
const app = new App({ name: "Shopping list", version: "1.0.0" });
```

If the script waits until after `app.connect()` to make its first `app.registerTool` call, or assigns `onlisttools` or `oncalltool` while no `tools` capability is declared, the SDK throws. The message closes with `(required for tools/list)` or `(required for tools/call)`, and it begins `Client does not support tool capability`.